Enabling code execution or the web-search fallback through a beta partway into a conversation can change the tool set without a single difference in the JSON body. The Claude API injects the tool on the server, and the changed tool set is visible to the check on replayed `thinking` blocks. Other header differences between requests are ignored, as headers are not part of the compared prefix. Tool-injecting beta headers are thus the only header case that matters to the preserved-thinking prefix check.